**For a tainted grant in the Claude storage Terraform plan, how do I choose between `terraform untaint` and `terraform state rm`?**

Check whether the grant actually exists in Google Cloud, and hold off on the plan while you do: a plan stating that a grant "is tainted, so must be replaced" should not be applied. This concerns the Terraform file for Google Cloud customer-owned storage under Enterprise Frontier Safeguards (beta).

If the grant is present in Google Cloud, run `terraform untaint` with the grant's address. If it is missing, run `terraform state rm` with its address, and then apply again. Avoid running `terraform taint` or `terraform apply -replace=...` on a grant yourself.